**What a connector label does in Claude**

A connector label in Claude (Verified, Community or Custom) records the level of review that the connector received from Anthropic. It has two practical effects. First, it influences how the connector is displayed and discovered in the Connectors Directory, Claude's catalog of connectors. Second, it affects some of what the connector can do inside Claude. For example, whether an MCP App's embedded websites and entry points are available depends on the connector's label.